**Briefing: questions about the corporate-legal setup interview**

This briefing covers the cold-start-interview skill of the corporate-legal plugin in Anthropic's GitHub repository anthropics/claude-for-legal. The skill is a set of instructions that Claude follows to interview a user and record a practice profile.

*Why does the interview begin with practice areas instead of workflows?*
Its opening statement says that before asking about specific workflows it wants to know which areas of corporate work are actually live for the user. The stated aim is, "That way I only set up what you need and skip the rest."

*What does the question about the user's role affect?*
The answer determines the work-product header on each memo, consent, minutes draft and diligence memo. Outputs for lawyers carry the privilege header, while outputs for non-lawyers are headed "research notes, review with counsel."

*When is Claude meant to stop and check with a non-lawyer?*
The skill has Claude announce a pause ahead of steps that have legal consequences. It lists responding to a regulator, clearing a launch, filing something, sending a demand, terminating someone and signing a contract. At each pause Claude is to ask whether the user has reviewed with an attorney and to prepare a short brief that makes the attorney conversation fast.

*Is this handling a disclaimer?*
The skill says it is not. In its account, the plugin is good at research, organization and structure, whereas licensed legal judgment about a person's specific situation is something a tool can't provide. It also claims that paying for a few hours of a lawyer's time at the right moment is usually cheaper than the mistake.